"Prompt evaluation" and "Prompt engineering techniques" are two consecutive modules in the Claude Academy course "Building with the Claude API". The first covers a typical eval (evaluation) workflow, generating test datasets, running the eval, model-based grading and code-based grading. The second covers being clear and direct, being specific, structuring with XML tags and providing examples. Each of the two modules ends with its own quiz.